**Q: Our shop-floor data is messy. Sometimes a shift is missing, sometimes dates land in the future, and names get spelled several ways. How does morning-plant-pulse cope with all that?**

The morning-plant-pulse skill in Claude for Manufacturing records these cases in `pulse_model.json`. Under `freshness`, a data gap becomes the first row of the page's freshness banner. A day whose MES (manufacturing execution system) output has fewer shifts than most days counts as a gap, not as a complete plant day. When `future_timestamps` flags a source, that source's dates are untrusted.

Spelling matches appear under `normalizations`, each with a `status`. Rules marked `approved` are used as they stand and never re-proposed. Every other rule is "proposed, awaiting approval", and its rows are provisional.